**We already have a sandbox environment in Claude Managed Agents. For my new agent, I assume I write a YAML file describing it so `ant apply` links the two?**

Don't write that file. A new `environments/<name>.yaml` would make `ant apply` create a second environment instead of pointing at the one you have. Environments are reusable across agents, and reuse works by ID. Leave the environment out of the command and apply only the agent:

```sh
ant apply agents/<name>.md
```

Then put the existing `env_...` ID wherever an environment is named. In runtime code, that is the `environment_id` argument to `sessions.create()`. For a scheduled agent, it is the `environment_id` field in the deployment file, `deployments/<name>.md`.